Yuki is building a web app where pottery teachers demonstrate glazing techniques on camera. She uses the Zoom Video SDK and wants the teacher's camera to start in high definition when the session opens.

The Zoom plugin's HD Video Resolution guide, in Anthropic's knowledge-work-plugins repository, turns on HD capture through options passed to `startVideo`:

```javascript
await stream.startVideo({
  hd: true,           // Enable 720p
  fullHd: true,       // Enable 1080p (if supported)
  captureWidth: 1280,
  captureHeight: 720
});
```

The option `hd: true` enables 720p. The option `fullHd: true` enables 1080p, with the condition that it is supported. In the example, `captureWidth` is 1280 and `captureHeight` is 720.

These flags are not sufficient alone. The same guide says that sending 720p requires the browser feature SharedArrayBuffer, and without it the sending resolution is capped at 360p. Yuki needs that in place on the teacher's page too.